**Q: What values does `service_tier` take in batch `params`? I tried to remember and came up with "priority".**

`"priority"` is not one of them. In the `params` of a Message Batch request (`POST /v1/messages/batches`), the `service_tier` parameter takes exactly two values, `"auto"` and `"standard_only"`:

```json
"service_tier": "standard_only"
```

Anthropic offers different levels of service for API requests, and this parameter determines whether the request uses priority capacity, if it is available, or standard capacity. The availability condition matters, since priority capacity is used only when there is some to use. The parameter is optional, so a request is valid without it.